**Loading address labels into TRES Finance from a spreadsheet**

A TRES Finance user who has a spreadsheet pairing blockchain addresses with names can turn those rows into address book entries without typing them in one at a time. The file may be CSV or XLSX. In Claude Code, this job is handled by the skill called tres-import-contacts, one of the skills in the TRES Finance plugin found in the GitHub repository anthropics/claude-plugins-community.